**Q: My MCP server requeues jobs when a worker gets busy. Can I flip the task from working back to submitted?**

That transition is not valid under SEP-1686 (Tasks), the Model Context Protocol proposal created 2025-10-20. Receivers, the parties that execute task-augmented requests, MUST only move tasks along the listed paths. A `working` task may move to `input_required` or to a terminal status: `completed`, `failed`, `cancelled` or `unknown`. An `input_required` task, one waiting on additional input from the requestor, may move to `working` or to one of those same terminal statuses. Neither status has a path back to `submitted`. SEP-1686 is a historical record of the experimental tasks feature in the `2025-11-25` specification, and the draft specification moves tasks into the `io.modelcontextprotocol/tasks` extension (SEP-2663).